The Sana from Workday connector for Claude gives Sana and other enabled agents two abilities. First, they can use worker and organization information, limited to what each person is allowed to see. Second, having used that information, they can complete supported actions in Workday. Both limits matter: the data is bounded by the individual's own visibility, and only actions that are supported can be carried out.